To pull transcripts of Claude in Chrome sessions, a Claude Enterprise organization calls the local session endpoints of Anthropic's Compliance API, where the feature is in beta. Anthropic's changelog entry of September 18, 2026 tells organizations to use the credential they already have, the Compliance Access Key. The scope it names for this access is `read:compliance_user_data`.